You're enabling the beta Enterprise Frontier Safeguards on Claude Models on Google Cloud (Anthropic managed), and the Claude Console won't let you pick its card. If this happens on workspace creation and your organization has Legacy Zero Data Retention (ZDR), stop without creating the workspace. Other organizations can create it and try the card on the Data retention page. Wherever you remain blocked, the Anthropic account team is the next contact, once you have confirmed that your bucket passed **Test setup**.